The resumption error details objects of the Claude API's beta Messages API number five, and each has an `error_code` field with its own fixed value:

- `BetaResumptionRequestChangedErrorDetails`: `"resumption_request_changed"`
- `BetaResumptionTokenCheckUnavailableErrorDetails`: `"resumption_token_check_unavailable"`
- `BetaResumptionTokenInvalidErrorDetails`: `"resumption_token_invalid"`
- `BetaResumptionTokenRequiredErrorDetails`: `"resumption_token_required"`
- `BetaResumptionTokenUnusableErrorDetails`: `"resumption_token_unusable"`

One of the five is named for a changed request, and the other four are named for the resumption token.